**Asked for `claude-fable-5`, got `claude-opus-4-8` and no sign of a refusal in `stop_reason`**

*I assumed `model` echoes my request, and that a refusal anywhere would show up in `stop_reason`. I'm on the Claude API with server-side fallback (beta) turned on.*

Neither assumption holds here. The top-level `model` identifies whichever model produced the message you got back. In your case `claude-fable-5` declined, `claude-opus-4-8` took over and finished normally, so the top-level fields look like this (other fields omitted):

```json
{
  "model": "claude-opus-4-8",
  "stop_reason": "end_turn",
  "stop_details": null
}
```

The decline is recorded elsewhere. The `fallback` block in `content` names `claude-fable-5` under `from.model`, and `usage.iterations` holds a `message` entry for it ahead of the `fallback_message` entry for `claude-opus-4-8`.